How many path patterns a Claude Tag domain entry has can be read from the Activity Feed, but what those patterns say cannot. The events for adding and changing an entry, `ccr_agent_proxy_rule_created` and `ccr_agent_proxy_rule_updated`, report a number in place of the pattern text. That number is in `path_pattern_count`. For the wording itself, read the domain entry. Claude Enterprise organizations alone can use the Claude Tag API during its beta.